**A fallback ran, but did it answer?**

Evidence that a backup model was tried is not evidence that it succeeded. With the Claude API's beta server-side `fallbacks` parameter, a `fallback_message` entry in `usage.iterations` shows that a fallback model ran, yet that model can refuse as well. The deciding field is `stop_reason`: if the final response holds `"refusal"`, the whole chain declined. Python code should test both signals:

```python
fallback_ran = any(
    entry.type == "fallback_message" for entry in response.usage.iterations or []
)
if fallback_ran and response.stop_reason != "refusal":
    print(f"Served by {response.model}")
```